**Anthropic's Bedrock prefix table and its limits**

Anthropic's table of Amazon Bedrock model IDs shows each Claude model's base ID and which inference profile prefixes (`global`, `us`, `eu`, `jp`, `au`) it takes. The table can differ from AWS's Anthropic model cards, because AWS adds prefixes during a model's life. Each card names the model's inference profile IDs and the regions in which each ID works, so it is the place to check a prefix that the table marks as unsupported.